A founder whose app summarizes contracts on the iPhone wonders whether other kinds of apps use local models the same way, and whether bringing in another model would mean abandoning the approach.

Anthropic's June 8, 2026 announcement of Claude support for Apple's Foundation Models framework speaks to both points. The framework gives developers native access to models from Swift. Anthropic said it already powered a range of on-device features, and named three: journaling apps that surface personalized prompts, document apps that summarize contracts, and learning apps that explain a concept at a student's level. The founder's app is the second pattern. Anthropic also said that adding Claude extends each of those patterns. The summary can stay on-device, and Anthropic's Swift package lets the app hand off to Claude when a request calls for multi-step reasoning.